`enabledPlugins` is the Claude Code settings key that names plugins to install and enable. An entry under this key in managed settings, the policy an organization delivers to its machines, can force-enable a plugin. Such a plugin still loads even when the user has disabled it in `~/.claude/settings.json`. A managed entry is only one example of the cause, since in general the plugin loads because some other settings source re-enabled it.